# The Anatomy of a Zero in a Claude App's Eval

A zero in an eval result says that an attempt earned nothing. It does not say why. For hill-climbing, where a Claude-powered app is changed and re-scored on a fixed eval round after round, the reason determines what to do next.

Four classes cover the causes: refusal, harness-or-serving error, timeout and genuine failure. Every attempt receives its class. A safety refusal does not show a lack of capability, and an attempt killed by the harness (the code that runs the cases) is neither a refusal nor a capability failure. One average would blur them together, so zeros from refusals and zeros from capability misses are reported separately.

Some zeros are anomalous. Consider an attempt marked completed, scored 0, whose wall-clock time and request count fall far under the normal floor for that task. Such zeros may be scrubbed, but the predicate that selects them has to be decided before the scores exist, and both raw and scrubbed numbers are reported.

Persistent zeros raise a different question. If a feature has not moved in three rounds, the fault may lie with the grader, with the harness or in something structural. Those possibilities are examined before more content is written for the feature.

Failed attempts can also carry a bill. When cost is a guardrail, cumulative spend is recomputed every round from the `results.jsonl` files together with the billed usage on failed attempts in `errors.jsonl`, then checked against the agreed ceiling. Exceeding the ceiling requires asking the user first. Reaching it while the test score is clearly still climbing calls for an offer to continue.